**I assumed subagent history disappears when the main chat compacts or when I quit Claude Code. Is that right?**

Neither event removes it. Claude Code stores subagent transcripts in separate files from the main conversation, so compacting the main conversation leaves them unaffected.

They also persist within their session. After restarting Claude Code, you can resume a subagent as long as you resume the same session it ran in, and then ask Claude to continue that subagent's work. The transcripts are not kept forever, though. Claude Code deletes them after the `cleanupPeriodDays` retention period, which is 30 days by default.